About 40% of production code written by Claude, with a human engineer reviewing it before release, was the 2025 figure at one Latin American e-commerce and financial technology company. By 2026 the balance had moved far enough that code written by people was the exception. Anthropic's case study reports this shift at Mercado Libre, which had rolled out Claude Code across its engineering organization.